The portfolio analysis workbook in the Claude Cookbook notebook "Claude Skills for financial applications" is an Excel file that Claude generates with Anthropic's `xlsx` skill. It is limited to 2 sheets, named "Portfolio Overview" and "Sector Analysis & Risk". The notebook describes this focused layout as optimized for the Skills API and gives an expected generation time of 1-2 minutes.